**A teammate and I were both editing organization webhooks, on different endpoints with different URLs, and my update came back 409. Did I send something invalid?**

Probably not. Organization webhooks requests (beta on the Claude API, under `/v1/organizations/webhooks`) return a `409` when another request changed your organization's endpoints at the same time. The condition concerns the organization's endpoints, so your teammate's change can collide with yours. Retry the request.

The other cause of a `409` is a request that would make two enabled organization webhook endpoints share a URL, and resending the same request doesn't resolve that one. If the `409` persists after a retry, list your endpoints with `GET /v1/organizations/webhooks` and compare each enabled endpoint's `url` with the one in your request.